Marguerite, a data engineer, has been handed a key for Anthropic's Compliance API and asked to fetch a chart file that Claude produced in a chat. She knows the address but is unsure how to present the key and which version value to send.

Anthropic's example request for downloading a Claude-generated file settles both questions. It puts the key in an `Authorization` header as a bearer token, read from the environment variable `ANTHROPIC_COMPLIANCE_API_KEY`, and it sets `anthropic-version` to `2026-10-21`:

```
anthropic-version: 2026-10-21
Authorization: Bearer $ANTHROPIC_COMPLIANCE_API_KEY
```

Marguerite stores her key in that variable and attaches both headers to `GET /v1/compliance/apps/chats/generated-files/{claude_gen_file_id}/content`. The endpoint also lists an `x-api-key` header, which is optional and absent from the example.